A newly hired developer learns that his company runs its sales operations on Dynamics 365 and builds internal apps on Power Platform. He works with an AI coding agent every day and asks two questions: where does the data for those products live, and can his agent reach it?

The Claude plugin marketplace listing for the Microsoft Dataverse plugin answers both. It describes Microsoft Dataverse as "the enterprise-grade data platform behind Dynamics 365 and Power Platform." The plugin's purpose is to connect AI coding agents to that platform. Because Dataverse sits behind both of the products his company uses, installing the Microsoft Dataverse plugin is the way to give his coding agent a connection to the platform underneath them.